The `GOOGLE_APPLICATION_CREDENTIALS` variable points Application Default Credentials (ADC) at a service account key file, and that is how a key file authenticates calls to Claude Models on Google Cloud (Anthropic managed). Its value is the file's path:

```bash
export GOOGLE_APPLICATION_CREDENTIALS=/path/to/service-account-key.json
```

The variable belongs to ADC. The SDK client for this offering has no credential environment variable of its own.